A purchasing agent at a stamping plant wants quotes from three suppliers and worries that one of them might see another's name on a shared message. The supplier-quote-request skill in the Claude for Manufacturing plugin handles this in Step 9. Claude drafts one email per supplier, addressed to that supplier only. Each draft passes through the outbound check, which reads what would go to the supplier, and sits between its own delimiters:

```
=== SUPPLIER EMAIL — SENDABLE — <supplier> ===
```

When something holds a draft, `HELD` takes the place of `SENDABLE`. The listed reasons are no address on file, no response date, an unverified revision, or an undecided approval. A condition that holds every draft is stated once above them, and each draft keeps a short held line and its own conditions. HELD is for emails only, so the RFQ (request for quote) package keeps its SENDABLE delimiter.